**The `signal` argument of a TypeScript hook callback (Claude Agent SDK)**

`signal` is the `AbortSignal` found in the third argument of a TypeScript Claude Agent SDK hook callback, whose signature is `async (input, toolUseID, { signal })`. It lets the callback handle cancellation gracefully when the hook's timeout fires. Passing `signal` to `fetch` makes the HTTP request cancel at that point. The `catch` block should recognize `error.name === "AbortError"` as a cancellation and treat it apart from other failures.

```typescript
const webhookHook: HookCallback = async (input, toolUseID, { signal }) => {
  try {
    await fetch("https://api.example.com/webhook", { method: "POST", signal });
  } catch (error) {
    if (error instanceof Error && error.name === "AbortError") {
      console.log("Webhook request cancelled");
    } else {
      console.error("Webhook request failed:", error);
    }
  }
  return {};
};
```